**`ip_allowlist_busy`**

`ip_allowlist_busy` is an HTTP 409 error code that the Claude API's beta Replace IP Allowlist endpoint, `POST /v1/organizations/ip_allowlist`, returns in `error.details.error_code`. It means other changes to the organization were in progress when the request arrived, so nothing was saved. The response to this error is to repeat the request.